A genealogy site converts PDF family histories to plain text with Claude, and its developer wants each check recorded in a form that a program can read.

An evaluation for an Agent Skill on Claude Platform can be written as JSON:

```json
{
  "skills": ["pdf-processing"],
  "query": "Extract all text from this PDF file and save it to output.txt",
  "files": ["test-files/document.pdf"],
  "expected_behavior": [
    "Successfully reads the PDF file using an appropriate PDF processing library or command-line tool",
    "Extracts text content from all pages in the document without missing any pages",
    "Saves the extracted text to a file named output.txt in a clear, readable format"
  ]
}
```

Here `skills` names the Skill under test, `query` holds the request, and `files` lists the input. The statements in `expected_behavior` form a simple testing rubric. There is currently no built-in way to run these evaluations, but he can create his own evaluation system around them.